**We use Claude Platform on AWS. How do we delete a memory store there? Same URL as the regular API?**

The host is different, and the request is signed with AWS SigV4. On Claude Platform on AWS, the beta delete call looks like this:

```bash
curl https://aws-external-anthropic.$AWS_REGION.api.aws/v1/memory_stores/$MEMORY_STORE_ID \
    -X DELETE \
    -H 'anthropic-version: 2026-10-21' \
    -H 'anthropic-beta: agent-memory-2026-07-22' \
    --aws-sigv4 "aws:amz:$AWS_REGION:aws-external-anthropic" \
    --user "$AWS_ACCESS_KEY_ID:$AWS_SECRET_ACCESS_KEY" \
    -H "x-amz-security-token: $AWS_SESSION_TOKEN" \
    -H "anthropic-workspace-id: $ANTHROPIC_AWS_WORKSPACE_ID"
```

Your AWS region appears in both the hostname and the signing string. The access key pair goes in `--user`, the session token goes in `x-amz-security-token`, and the workspace ID goes in `anthropic-workspace-id`. `MEMORY_STORE_ID` is the `memstore_...` ID. The deletion can't be undone and also removes the store's memories and memory versions.